An advisor's thread and an outcome evaluation's thread in Claude Managed Agents are unaffected when a session lets its agent work through open tool calls. The threads that do take on the behavior are the primary one, those of subagents and those of workflow runs, whose waiting calls show up on the session stream as each occurs. The session-level setting with this reach is `async_tools`.